# Decision guide: limiting which URLs `web_fetch` may reach in `anthropic_beta_agent`

The `anthropic_beta_agent` resource of the Anthropic Terraform provider, which is in public beta, defines a Managed Agents agent. Its `web_fetch` tool is configured under `tools.agent_toolset_20260401.configs`. Three optional attributes there decide which URLs the tool may fetch: two filter by host, and one filters by where a URL came from.

**When the agent should fetch only from a known set of sites,** use `allowed_domains`. The tool then fetches a URL only if its host is a listed domain or a subdomain of one.

**When a few sites should be kept out,** use `blocked_domains`. The tool never fetches a URL whose host matches a listed domain or falls under one as a subdomain.

**When both lists seem useful,** one has to be chosen. `allowed_domains` and `blocked_domains` cannot be combined.

Either list is a List of String and follows the same rules. Entries are plain hostnames, such as "docs.example.com" for the allow list or "ads.example.com" for the block list, written without a scheme, port or path. The limit is 64 entries. An empty list is rejected, so a configuration with no domains to list omits the field.

**When the origin of a link matters,** use `url_sources`. It specifies which sources contribute URLs that the tool may fetch, through the nested attributes `client_tool_results`, `server_tool_results` and `user_input`. Leaving `url_sources` out allows every source.

```terraform
tools = [{
  agent_toolset_20260401 = {
    configs = [{ web_fetch = { blocked_domains = ["ads.example.com"] } }]
  }
}]
```

This snippet keeps the tool away from `ads.example.com` and its subdomains. It has no `url_sources`, so every source may still contribute URLs.